Gabriel wrote a small script that fetches his gateway key for Claude Code. To be friendly, it prints "Fetching key..." before the key itself. It looks fine in his terminal, yet Claude Code won't accept its output.

The script is acting as an `apiKeyHelper`, the command that Claude Code runs to get the credential for an LLM gateway (the organization's proxy to the model provider). A helper can be any shell command that prints the current credential to stdout. Claude Code runs it through the system shell, so on Windows it can be an executable or a PowerShell invocation.

The command must print nothing but the credential. On Claude Code v2.1.227 or later, a banner or a log line printed alongside the key makes the helper fail. Gabriel removes the "Fetching key..." line so that the key is the only output.